**Q: I've always assumed developers mostly ignore AI review comments. Wasn't that the case with Graphite's Claude-based reviewer too?**

No, the numbers in Anthropic's Graphite case study point the other way. Graphite, a developer platform whose AI code reviewer is powered by Claude, reported a 67% implementation rate, meaning that 67% of the AI's suggestions led to code changes. The AI-generated comments also received a 96% positive feedback rate. The two figures measure different things: 96% describes the feedback given on the comments, while 67% describes how often a suggested change was actually made in the code.